One event per document is the usual yield when a legal timeline is assembled, although an undated document may give none and a meeting summary covering several decisions may give more. The dated events fall into five types, each with its own pattern:

- Email: `[date] [sender] told [recipient] [subject/content]`
- Meeting: `[date] [attendees] met about [topic]`
- Decision: `[date] [decision-maker] decided [what]`
- Filing or pleading: `[date] [party] filed [motion/complaint/response]`
- External event: `[date] [thing happened]`

These patterns come from Step 3, "Extract events", of the `/chronology` skill in Anthropic's litigation-legal plugin (anthropics/claude-for-legal).